Ten log lines can arrive from a build in the time between two requests to Claude. Sent as ten separate updates, they would cost ten requests and ten responses. An application should hold the lines and deliver them together in one `tool_result` block with `status: "running"`. That single block is one progress update in async tools, the Claude Messages API feature that lets a slow tool call be answered immediately and its output be sent later.